**The "Delete Selected" button in the Claude app**

"Delete Selected" is the button that removes multiple conversations at once in the Claude app. It is the last step of a short sequence:

1. Hover over the left side of the window and select "View all" to reach Recents, the list of conversations.
2. Hover over each conversation to remove and check the selection box that appears.
3. Click "Delete Selected".

The button acts on the conversations whose boxes were checked.